While wiring Claude Opus 5.6 into a bike-share company's ticket-sorting service, a developer hunts for a switch that turns the model's reasoning on for tangled billing disputes and off for one-line "dock is jammed" reports.

Claude Opus 5.6 has no such switch, because adaptive thinking is always on for this model. Adaptive thinking means that the model itself decides how much to think about a request. What the developer controls is the depth of that thinking, through the effort parameter.

On the Claude API, effort for Claude Opus 5.6 defaults to `medium`, so every ticket sent without an effort value is handled at that level. The design to build is therefore not an on/off flag but an effort value chosen per ticket type: leave the default where the results are good, and set effort explicitly where a category needs a different depth.